**A user keeps snapping back to the old tier**

Every time Anneke moves an engineer at her public works department to a different seat tier, he ends up back on the old one. She has redone the change three times and started setting a reminder to repeat it.

In Claude for Government, directory groups can be mapped to seat tiers. If one of a user's directory groups is mapped to another tier, that mapping puts the user back on it after a manual change in the **Seat tier** dropdown on the **Users** page. Repeating the edit won't hold. Anneke needs to fix the source first, either by changing the group-to-tier mapping or by changing which directory groups the engineer belongs to. Then she can set his tier.